**Doesn't the tool runner deal with garbage tool JSON by itself?**

*I picked the Claude tool runner (beta) so I wouldn't have to manage the loop. Streaming is on, with `eager_input_streaming` enabled for my tools.*

Not when the JSON cannot be parsed at all. Eager input streaming sends tool input without server-side validation, and both the Python and TypeScript tool runners surface the resulting parse error from their iteration. In Python that error is a `ValueError`. Put your guard around the loop that iterates the runner. Because the SDK raised before the `tool_use` block completed, you have no `tool_use_id`, so an error `tool_result` is not an option. Recover by re-issuing the request. Catch only the parse error, let typed API errors such as `RateLimitError` and `AuthenticationError` propagate, and limit the number of retries.